The k12-check-for-understanding skill in Anthropic's k12-teacher-skills repository fixes when verification of a math check may begin. Step 6 (Verify) starts only once both files, the student check and the teacher guide, exist. Claude is told not to open `references/verification.md` during Step 4 (building) or Step 5 (output). The skill's reason is that the file "is a gate on the written artifact, not build guidance," and that reading it early turns it back into a checklist ticked against what Claude meant to write.